**Q: Saved environments in Desktop's Code tab: how do I launch from one, change one, get rid of one?**

Find the entry first. Saved environments, which record where Claude runs, are listed in the environment selector of Claude Desktop's Code tab. If the prompt box is in the middle of the window, open the folder menu (the first control under the box) and then the **Environments** submenu.

- **Launch**: select the entry to start a session there.
- **Change**: hover over the entry and click the gear icon.
- **Remove a local or SSH environment**: click **Delete environment** in **Edit environment**.

Cloud environments are handled differently when you're done with them: you archive a cloud environment.